A 6,000-8,000 word company research document, a financial model with all 6 tabs, a valuation analysis carrying a price target and recommendation, and a zip file of 25-35 charts: these are the outputs of Tasks 1, 2, 3 and 4, in that order, in Anthropic's initiating-coverage equity research skill. Each one is marked as required before the skill's final step, Task 5 (Report Assembly), can begin.